**Q: I'm a product manager, and I spend ages in workshops gathering requirements. What happens to planning and design in Anthropic's AI-native SDLC playbook?**

Both stages of the software development lifecycle (SDLC) change shape. Traditional planning gathers requirements by committee, distills them through workshops and sign-offs, and writes them up by hand. In the playbook's Plan stage, Claude synthesizes pain points straight from where they originate and captures them in `intent.md`, a file that is human readable and machine actionable. Traditional design has analysts write a spec that designers then parse. In the playbook's Design stage, requirements and design are compressed into one working session with an agent. That session is guided by standards encoded as skills, versioned in git.